**Q: I'm new to the TypeScript Agent SDK. Which function do I use to define my own tool, and what does it expect?**

Use `tool()`, exported by `@anthropic-ai/claude-agent-sdk`. It creates a type-safe MCP (Model Context Protocol) tool definition for use with SDK MCP servers, the in-process servers that `createSdkMcpServer()` builds. It takes four required positional arguments and one optional one:

```typescript
function tool<Schema extends AnyZodRawShape>(
  name: string,
  description: string,
  inputSchema: Schema,
  handler: (args: InferShape<Schema>, extra: unknown) => Promise<CallToolResult>,
  extras?: { annotations?: ToolAnnotations; searchHint?: string; alwaysLoad?: boolean }
): SdkMcpToolDefinition<Schema>;
```

The order is the tool's name, a description of what it does, its input schema, the handler that runs it, and optional extras. The return value is an `SdkMcpToolDefinition<Schema>`, which you place in the `tools` array of `createSdkMcpServer()`.